Mei is a computer science student using Claude Code in VS Code for a class project. The extension restarted, and when she went back to her conversation she saw a notice that it was "still open somewhere else". She has no other window or terminal running it.

A leftover process can explain the message. Claude Code 2.1.307 (October 21, 2026) extended the VS Code extension's "still open somewhere else" notice so that it also covers a Claude process left over from an extension restart. Such a process usually ends on its own within about 10 minutes. Since Mei's notice appeared right after a restart, waiting that long is a reasonable first step. The 10 minutes describes the usual case and is not a guarantee.